**The `agent.message` case and what it usually shows**

The `agent.message` case in the Python client from the Claude Managed Agents (beta) async tools tutorial prints each text block that the agent sends:

```python
case "agent.message":
    for block in event.content:
        if block.type == "text":
            print(block.text)
```

The tutorial's agent runs on `claude-opus-5-6` and is asked for two things: a deploy of `main` to staging and a release note draft. Its printed messages usually contain both the draft and the deploy's outcome. That is typical output, not a guarantee for every run.